Sales reps report that the company's proposal-writing add-on started behaving differently last week. The operations analyst who looks after it wants to see its release history and then examine the latest release more closely.

Two Claude API endpoints cover this. List Plugin Versions returns a Plugin's versions, newest first, so the most recent uploads come at the top:

```
GET /v1/organizations/plugins/{plugin_id}/versions
```

Get Plugin Version retrieves a single version:

```
GET /v1/organizations/plugins/{plugin_id}/versions/{version}
```

This second endpoint fetches either one version of the Plugin by its ID or the Plugin's newest version. The analyst can scan the list for the sequence of versions, then request the newest version and an earlier one by ID to look at each in turn.